Sponsorship is a prerequisite for formal review of a SEP, a Model Context Protocol (MCP) proposal, under SEP-3398 (accepted 2026-10-14). The sponsor is either a Working Group or the Core Maintainer group, and a named representative acts on that group's behalf. Sponsorship means the group supports bringing the proposal to review. It does not accept the proposal, since formal acceptance needs a separate decision.